**What setup details survive in a Claude Code transcript?**

*So a teammate asked which MCP servers a session had connected and what Claude was reasoning about. I said the Compliance API would show it. Was I wrong?*

Yes, on both counts. Local session transcripts (Claude Enterprise only) never include thinking blocks, and tool definitions and MCP server configuration aren't part of them either. You see the tool calls that were made, but not the definitions behind them.

Two kinds of setup can appear. Project instruction files such as `CLAUDE.md` show up as ordinary user-role content. Skill content is present only when the client sends it as message content, and nothing distinguishes it from other user text, so you can't filter it out by a field.